**Q: One request earlier or later around compaction can't matter much, right? I'd bundle my config changes with the request that crosses the threshold.**

That one request made a measurable difference on Claude Sonnet 5 with the 5-minute prompt cache. On August 25, 2026, Anthropic ran six triage-agent sessions that switched from low to default effort and added a tool on the request that triggered the first compaction. They cost $0.92 per session, against $0.75 for sessions that made both changes on the first request after the first compaction. Compaction runs a summarization pass over the context, and the changes made that pass write the 81,000-token context to the cache instead of reading it. The pass cost $0.21 rather than $0.04.